**What happens after removing a Claude Tag allow or block entry**

Removing an allow or block entry from a Claude Tag Bundle does not fix the outcome for the requests it used to govern. Their fate passes to what else covers them, whether the removed entry had let them through or refused them. Such entries are Bundle Domains, and the beta Claude API call that removes one is Delete Bundle Domain:

```
DELETE /v1/organizations/claude_tag/bundles/{bundle_id}/domains/{domain_id}
```